**Three people in Syracuse University's Claude rollout**

When Anthropic interviewed Jeff Rubin, Senior Vice President and Chief Digital Officer at Syracuse University, about giving Claude to the whole campus, he illustrated several points with individual members of the university community. None is named, and each account is Rubin's.

**The skeptic.** Among the biggest detractors was someone genuinely afraid that the effort would ruin education. Rubin reported that she recently wrote to say she was excited about the future. He attributed the change to her having been heard. As he saw it, she realized that the program was meant to educate her just as much as the students.

**The budget planning officer.** This officer told Rubin's team that work which used to take him hours he now finished in minutes with Claude. A colleague of Rubin's asked whether he had gone home early. He had not. His answer was that he got more work done.

**The classroom development staff member.** Rubin offered this case to show that Claude Code, Anthropic's coding tool, was reaching people other than developers. The staff member doesn't know Python. One week after Syracuse turned Claude Code on, he closed the door of a conference room and opened a session to prototype control system software. Rubin's comment was that this is the kind of thing that makes you think, "Okay, this is real."